Several routes into Claude stay open for a person whom a Claude Enterprise organization has just signed out. A computer linked to Cowork remains linked, scheduled and GitHub-triggered routines go on launching sessions, and Claude Code cloud sessions keep running. The person's API keys still work, as do OAuth tokens belonging to other organizations or to the account itself. All of these fall outside the reach of the beta Admin API request `POST /v1/organizations/users/{user_id}/sign_out`.